A service owner for a ticket-booking API is choosing which number to watch automatically and wonders what the agent would do when it goes out of range. Anthropic's AI-native SDLC playbook gives three examples of control-band monitoring, in which a deterministic script invokes Claude when a metric leaves the bands around its baseline (σ is one standard deviation).

- When the CI test failure rate breaches 3σ, the agent quarantines the flaky test or opens a revert PR, and the review gate decides.
- When the post-deploy 5xx rate breaches 3σ with a deployment in the window, the agent triggers the existing rollback pipeline.
- When PR cycle time trips a drift rule, the agent writes a report for engineering leadership.

For the booking API, the 5xx case is the closest match, provided a rollback path already exists. The third example shows that the harness works for process metrics as well as production ones.